Create Bundle Credential, a beta Claude API endpoint, changes what Claude Tag sessions can reach. Once the credential (a secret for an outside service) is on a Bundle, sessions using that Bundle can reach the credential's hosts and paths with any HTTP method, and Claude Tag adds the credential to those requests. Two exceptions hold in an Anthropic-hosted environment: this does not apply to Claude's fetch tool, and it does not apply to API requests and Git operations on GitHub.